**Does upgrading a classic claude.ai project convert it in place? I figured it would be the same project with a new interface.**

It doesn't convert in place. An upgrade does two things: it archives the classic project, and it creates the upgraded project, which is a project in the new projects experience with its own ID. Afterward you have two projects and two IDs.

Keep this in mind when you go through IDs for the project tag endpoints (beta, header `ce-project-tags-2026-10-09`). An archived classic project might be one that was upgraded rather than one that a team stopped using. In that case, new work runs in the upgraded project.